A developer on support duty regularly loses a whole morning tracking down one defect and wants evidence that the time can shrink. Adalat AI, the Indian legal-tech nonprofit, reported such a change in Anthropic's case study: bug resolution dropped from half-day investigations to under two hours. The case study also describes a more robust codebase with fewer issues reaching production. It credits that outcome to Claude Code combined with test-driven development practices, in which tests guide how the code is written, so the tool was not the only ingredient. Rapid bug resolution is one of the jobs for which Adalat AI's core engineering team uses Claude Code, alongside an additional layer of code review.